# Review: a Claude Code adoption report that shows no names

A teammate wants a report of plugin installs and skill use by name, built on Claude Code's OpenTelemetry events. The submitted configuration is:

```bash
export CLAUDE_CODE_ENABLE_TELEMETRY=1
export OTEL_LOGS_EXPORTER=otlp
export OTEL_EXPORTER_OTLP_PROTOCOL=grpc
export OTEL_EXPORTER_OTLP_ENDPOINT=http://localhost:4317
```

**Comment 1: third-party installs will be nameless.** `claude_code.plugin_installed` fires when an install finishes, such as one started from `/plugin`. For third-party marketplaces, this setup leaves out `plugin.name`, `marketplace.name` and `plugin.version`. The report can still split installs by `marketplace.is_official` (`"true"` for an official Anthropic marketplace, otherwise `"false"`) and by `install.trigger` (`"cli"` or `"ui"`).

**Comment 2: many skills will merge into one row.** On `claude_code.skill_activated`, user-defined skills and third-party plugin skills all report `skill.name` as `"custom_skill"`. The owning plugin's `plugin.name` and `marketplace.name` show up only for plugins from an official marketplace.

**Requested change.** One line reveals the names in both events:

```bash
export OTEL_LOG_TOOL_DETAILS=1
```

An install's `plugin.version` still depends on the marketplace entry declaring it.

**Comment 3: skill counts include more than slash commands.** The skill event covers calls that Claude makes through the Skill tool as well as skills a person runs as a `/` command. Break the total down by `invocation_trigger`, whose values are `"user-slash"`, `"claude-proactive"` and `"nested-skill"`. Add `skill.source` to show where each skill was loaded from, such as `"projectSettings"`, `"userSettings"`, `"bundled"` or `"plugin"`. A filter on `skill.kind` must allow for its absence, since only workflow skills carry it, with the value `"workflow"`.